**Q: Results for an older Claude batch won't download. Doesn't the retention clock start once processing is done?**

It starts earlier than that. For the Message Batches API, the 29-day download period counts from the batch's `created_at` timestamp. The `ended_at` time, when processing finished, plays no part. Compare today's date with `created_at`: once 29 days have passed, the results are no longer available for download.

If the batch is younger than 29 days, confirm that nobody canceled it. Cancellation is the other thing to rule out when a batch behaves unexpectedly. A canceled batch ends up with the status `ended` and might contain only partial results, for requests processed before the cancellation.